`server.resources.limits.memory` sets the server's memory limit in a Kubernetes deployment of self-hosted Claude Managed Agents. During a rollback, repeat any limit that your server has now in the old files. On Docker Compose, set it on the server's service in the old `docker-compose.yml`. This matters because a session that has outgrown the old release's limits ends permanently at its next turn.